Eight explanations cover the levers (candidate latency changes) that a measured search on a Claude API workload looks at but leaves untested. Three concern the lever and the current setup: doesn't apply here, not available, already in the baseline. Two concern money: above your cost limit, which is given with the price, and out of budget. The other three are not asked for, small expected gain, and needs an eval. In the options table, one of these is written beside the status "not tried".